**We registered our bucket with Anthropic as External Storage. Where in the audit feed can I see that it got through verification and was turned on?**

Look for `org_external_storage_activated` in the Compliance API activity feed. That activity records that an organization activated its External Storage after the storage passed verification. It is separate from `org_external_storage_created`, which records the registration of a bucket the organization owns.

```
GET /v1/compliance/activities?activity_types[]=org_external_storage_activated
```

The activation record includes `external_storage_id`, the tagged ID of the activated External Storage, and an `actor` field. Match that ID against the one in the creation activity to confirm that it is the same storage.